**How to make a first spend limit call with the Claude Enterprise Admin API**

Check eligibility first. The Claude Enterprise Admin API is in public beta, and your organization needs a Claude Enterprise plan with usage credits enabled. If credits are off, the Primary Owner can switch them on under Billing settings in Claude.

1. Have the Primary Owner of the Claude Enterprise parent organization sign in. No one else can create Admin API keys.
2. Open Organization settings > API and find the Keys section.
3. Create a key, give it a name and pick its scopes. A scope here is a permission on the key: `read:spend_limits` covers every GET endpoint, and `write:spend_limits` covers POST and DELETE. One key may mix scopes from different APIs, for example `read:analytics` with `read:spend_limits`.
4. Copy the secret, which begins with `sk-ant-api01-`, into your secrets manager right away, because the full value is displayed only once. Never share it publicly or check it into source control.
5. Send a request to `https://api.anthropic.com` with the key in the `x-api-key` header, which every request needs:

```bash
curl "https://api.anthropic.com/v1/organizations/spend_limits/effective" \
  -H "x-api-key: $ADMIN_API_KEY"
```

This call returns each member's effective limit (the cap that applies to that member) and period-to-date spend. It is one of four endpoints in the spend limits resource, which also sets and clears per-user overrides. The other three are `GET /v1/organizations/spend_limits/{spend_limit_id}`, `POST /v1/organizations/spend_limits` and `DELETE /v1/organizations/spend_limits/{spend_limit_id}`.

When you add a list parameter to a query, repeat its name with `[]` once per value:

```
user_ids[]=user_01AbCdEfGh&user_ids[]=user_01JkLmNoPq
```